**Requirements of the MCP Inspector TUI**

The MCP Inspector TUI is the terminal interface of the Model Context Protocol Inspector, started with the `--tui` flag. It needs a real TTY, meaning an actual interactive terminal, and that TTY has to support raw mode. A headless CI job is not a place where the TUI will run usefully. For that environment, use the Inspector's CLI instead.